Can an agent session use a Haiku model? It can use either `claude-haiku-4-5-20251001` or `claude-haiku-5-5`. Mythos offers four options, `claude-mythos-preview`, `claude-mythos-5`, `claude-mythos-5-1`, and `claude-mythos-5-2`, while Fable offers three, `claude-fable-5`, `claude-fable-5-1`, and `claude-fable-5-2`. Each of these IDs is a supported model for Claude Managed Agents, which is in beta on the Claude API and on Claude Platform on AWS.